A solo founder has moved his app off an old hosting provider and wants to switch off that provider's sign-in path to Claude straight from a terminal, without writing a program.

One curl command to the Claude API's beta Archive Federation Rule endpoint does it. A federation rule binds an external OIDC identity to Anthropic, and archiving it is a POST with an empty body:

```bash
curl https://api.anthropic.com/v1/organizations/federation_rules/$FEDERATION_RULE_ID/archive \
    -X POST \
    -H 'Content-Length: 0' \
    -H 'anthropic-version: 2026-10-21' \
    -H "Authorization: Bearer $ANTHROPIC_API_KEY"
```

`FEDERATION_RULE_ID` holds the rule's ID. Despite its name, `ANTHROPIC_API_KEY` must hold an OAuth access token with the `org:admin` scope, obtained from `ant auth login --scope org:admin` or a workload identity federation rule. An Admin API key is not accepted. Token exchange stops immediately, while tokens already minted stay valid until they expire.